Claude Science requires a Pro, Max, Ultra, Team, or Enterprise plan. It is in beta, and some Team and Enterprise organizations don't have it yet. Visit claude.ai/science to see whether it's available to you. The Free plan doesn't include Claude Science. If you're on Free and used the standalone Claude Science app with the same account, you may be able to add some of your app projects to Claude at claude.ai/move-claude-science, but using Claude Science itself takes a paid plan.